**Q: I thought sessions running on someone's own laptop were invisible to the Claude Compliance API. A coworker disagrees. Who's right?**

Your coworker. On August 11, 2026, the Compliance API began returning transcripts of Cowork and Claude Code sessions that run on users' machines, in beta for Claude Enterprise organizations:

```
GET /v1/compliance/apps/sessions/local
GET /v1/compliance/apps/sessions/local/{session_id}
GET /v1/compliance/apps/sessions/local/{session_id}/messages
```

In order, these list sessions across your organization, retrieve one session's metadata, and return its transcript. All three use your existing Compliance Access Key with the `read:compliance_user_data` scope. The beta label came off for Cowork and Claude Code sessions on August 26, 2026.